**Q: Which slash commands in DataHub Skills work with the catalog?**

The DataHub Skills plugin in the Claude marketplace provides five commands whose names start with `/catalog-`:

- `/catalog-enrich` adds or updates metadata in DataHub: descriptions, tags, glossary terms and ownership.
- `/catalog-lineage` explores lineage, traces data dependencies and performs impact analysis.
- `/catalog-quality` manages data quality through assertions, incidents and subscriptions.
- `/catalog-search` searches the DataHub catalog and answers questions about your data.
- `/catalog-setup` sets up the DataHub connection, installs the CLI, and configures authentication and default scopes.